The knowledge cutoff is the point at which a generative AI model stopped reading. Claude Academy's AI Capabilities and Limitations course teaches that everything such a model knows comes from its training data, and that this knowledge is frozen at the cutoff. Anything that happened afterward is out of reach unless the model is given tools. A model working with no tools has no access to information from any later date.